An AI agent that needs cash flow analysis, risk and performance measures, market aggregates, comparables or benchmarking from Trepp does not receive them as static reports. Trepp makes each one a capability that the agent calls and combines with others into an analytical workflow. These capabilities form the analytics layer of TreppMCP, the connector Trepp lists on the Claude marketplace.